**Immediate answers from a knowledge base or policy doc**

A teammate asks "what's the onboarding process?" in a reference or policy channel, and Claude answers from the policy doc although nobody tagged it. The same pattern holds in a support or feedback channel, where Claude draws on the channel's knowledge base and the asker hears back right away. No person has to step in and @-mention Claude first. Both cases are uses of untagged replies in Claude Tag, which happen when automatic replies are on for the channel.